# Design note: hosting constraints for a Claude apps gateway

**Scope.** This note records the platform limits that shape a deployment of the Claude apps gateway, the self-hosted server between Claude Code clients and a model provider. The server ships in the `claude` binary and starts with:

```
claude gateway --config gateway.yaml
```

**Operating system.** Production hosts run Linux. Windows server is not supported, and macOS is for local development only.

**Packaging.** No Helm chart is available. The gateway runs as a standard stateless Deployment, so the platform team doesn't plan around a chart. Kubernetes and Cloud Run are the production options when moving on from the quickstart's Compose setup.

**Authentication protocol.** Developers sign in through the corporate identity provider (IdP), and the gateway accepts any IdP that is compliant with OIDC (OpenID Connect). SAML, LDAP, and other non-OIDC authentication are not supported. Where the company directory speaks only one of those, an OIDC bridge goes in front of the gateway.

**Instance count.** One gateway trusts one OIDC issuer, because multi-tenant operation isn't supported. A company whose two divisions sign in through two different issuers therefore runs two separate gateway instances.

**Telemetry transport.** The gateway fans telemetry out to its configured destinations using the OpenTelemetry Protocol (OTLP) over HTTP, and each export is stamped with identity. Protobuf and JSON encodings both work. OTLP/gRPC is not supported, so every destination collector has to receive OTLP over HTTP.

**Resulting checklist.** The deployment needs Linux hosts, a stateless Deployment without a Helm chart, one OIDC issuer per instance, and collectors that accept OTLP/HTTP.